The grader is one of three parts of an eval for a Claude-powered app, alongside the set of input examples and the way of running the app on them. Its job applies to each input individually: it takes the output that the app produced for that input and turns it into a result. That result has one of two forms, a score or a pass/fail verdict. No input in the set goes without one.